**Risk register: restoring a database backup in self-hosted Claude Managed Agents**

Each risk below arises after the backup is loaded into a second database and before the old server starts.

| Risk | Applies when | Mitigation |
|---|---|---|
| Sessions created since the backup lose their files before you copy them | Kubernetes, if the databases are renamed while components still run | Stop the dispatcher (it manages sandboxes) and end sandbox pods in every environment, stop the servers next, and rename last |
| A rename is refused because the database is in use | Kubernetes, with connections still open, such as a connection pooler's | Close what `pg_stat_activity` lists, then rerun each failed statement |
| The server uses a secret that was retired | A vault credential was replaced or removed after the backup | Revoke the earlier credential at the service that issued it |
| A schedule fires that someone had archived, paused or edited | Backups taken on 0.20.0 or later | Pause all scheduled deployments with the statement below |
| A dynamic workflow run repeats its actions | Backups taken on 0.20.0 or later | End runs that must not continue with `cma-server sched` |

The last three risks share a trigger: server startup. The restored database contains backup-time secrets that are usable immediately, the backup's schedules take effect, and every workflow run that was open at backup time resumes.

```sql
UPDATE deployments SET paused = TRUE, next_run_at = NULL
  WHERE archived_at IS NULL AND NOT paused RETURNING id;
```

Keep the output, because it records the IDs that you paused. `cma-server sched` lists and ends runs while no server is running, and the documentation in the new release's archive shows how to use it.